**Q: One of my MCP tools takes ages to finish. Do long-running calls work in Claude Code forks and subagents, and can I switch them off?**

Those long-running tool calls are called MCP tasks, and Claude Code 2.1.347 (December 14, 2026) extended where they work. The release added them in three places:

- in forks
- in subagents in VS Code and Claude Desktop
- in both of those apps on Bedrock, Vertex and Foundry

To turn MCP tasks off, set this environment variable:

```
CLAUDE_CODE_DISABLE_MCP_TASKS=1
```

Note that the subagent support in that release was for VS Code and Claude Desktop specifically, so check which app you're using if a subagent's MCP task doesn't behave as you expect.